Roughly daily traffic from a device to `ports.ubuntu.com` (Arm devices, Macs with Apple silicon among them) or to `security.ubuntu.com` and `archive.ubuntu.com` (x64 devices) is a check for Ubuntu security updates. It travels over HTTPS, port 443; versions earlier than Claude Desktop 19.9903.0 use HTTP, port 80. In Claude Desktop on third-party (3P), the check comes from the virtual machine that runs tasks' shell commands, which looks for updates to its own operating system while it is running.